**What makes a team of people and AI agents healthy**

A team that mixes people with AI agents depends on four things: roles that are clear, a north star goal that is written down, release that happens gradually, and the right access to information. Together these are called the four principles of healthy human-agent teams. A learner who wants to practice applying them will find them taught in "Building Effective Human-Agent Teams," a course on Claude Academy.